**The `whsec_` signing secret in Inference hooks**

The `whsec_` prefix precedes the signing secret for Inference hooks, the Claude Enterprise feature in which Anthropic sends signed requests to your AI security server for allow or deny verdicts. The secret is the value after that prefix, encoded in the standard base64 alphabet with `+` and `/`. The signature in the `webhook-signature` header uses the same alphabet. A URL-safe decoder derives the wrong key bytes whenever the secret contains `+` or `/`, which is most of the time. Python's standard decoder handles it correctly:

```python
key = base64.b64decode(secret.removeprefix("whsec_"), validate=True)
```